**The final response asks for tools but contains no call**

A response on the Claude API can end with `stop_reason` `tool_use` and still have no `tool_use` block in it. On a request using the Resumable Messages beta, the calls may sit in earlier responses of the same turn, from before a pause. Gather them from all the turn's responses, leave out skipped calls, and run the rest. Your next request carries a new `user` message with one `tool_result` for each call run. It omits the resumption token while `resumption` stays enabled.